**Input schemas in the mcp-builder skill**

Anthropic's mcp-builder skill, part of the anthropics/skills GitHub repository, sets rules for the input schema of every tool in an MCP (Model Context Protocol) server. The schema describes the parameters a tool accepts. The skill says to write it with Zod when the server is in TypeScript and with Pydantic when it is in Python. Each schema should include constraints and clear descriptions, and the field descriptions should contain examples.